**Q: Should I keep two copies of my `deploy` tool schema, a blocking one and an async one?**

A single definition covers both. In Claude Managed Agents (beta, header `managed-agents-2026-04-01`), async tools, which let your client run a tool in the background while it keeps messaging the agent, require no change to a custom tool's definition. This entry works untouched:

```python
{
    "type": "custom",
    "name": "deploy",
    "description": "Deploy a Git branch to staging",
    "input_schema": {
        "type": "object",
        "properties": {
            "branch": {"type": "string", "description": "Branch name"},
        },
        "required": ["branch"],
    },
}
```

The `type` stays `"custom"`, and `name`, `description` and `input_schema` keep their values. The switch lives elsewhere: you turn async tools on when you create the session for the agent, so the tool's JSON carries nothing about it.